**`resource` in `inferenceGatewayOidc` (Claude Desktop on 3P)**

`resource` sets the access-token audience of the gateway or proxy in Claude Desktop on third-party (3P). Its value is an https URL or an AD FS relying-party identifier. Use it only with `bearerTokenType` set to `access_token`, and only if your identity provider supports RFC 8707. Leave it unset for Entra ID. After you change it, users must sign in again. The attribute belongs to `inferenceGatewayOidc`, which is deprecated but keeps working.